**Hey! My data extraction job on Claude Opus 4.5 uses tools and custom sampling settings. What do I need to review before switching on a thinking budget?**

Review `tool_choice` and three sampling fields. With extended thinking, the deprecated mode that uses thinking type `"enabled"` and `budget_tokens`, `tool_choice` supports only two options: `auto` and `none`. If the job uses any other `tool_choice` setting, that setting can't be combined with extended thinking.

The sampling parameters `temperature`, `top_p`, and `top_k` are limited while thinking is on, so compare your custom values against the sampling limits for thinking before you deploy.